A customer who qualified on the day you began serving them with zero data retention (ZDR) goes on qualifying, even when a later version of Anthropic's eligibility list leaves them out. The exception on Claude Platform is word from Anthropic telling you otherwise. For Claude Opus 5.6, the moment that counts is the first time you serve them with ZDR on or after February 1, 2027. Being taken off the eligibility list after that point doesn't end eligibility by itself.